**How long a Managed Agents system prompt can be**

A system prompt for a Managed Agents agent can run up to 400,000 bytes of UTF-8 text. You supply it at creation time in the request body of `POST /v1/agents`, the Claude API's Create Agent endpoint, which is a beta and requires the header `anthropic-beta: managed-agents-2026-04-01`. The field that carries the prompt is named `system`. Sending it is optional, and null is accepted in place of a string.

```json
{"system": "Answer questions about the team's build scripts."}
```